Verdicts in Inference hooks have two outcomes, allow and deny. A Claude Enterprise organization's AI security server returns one of them for a governed request: `{"action": "allow"}` lets it proceed, while a deny rejects it and carries a user-facing reason in `deny_reason`. Rewriting or redacting a prompt is not supported, so the server can't hand back a modified version for Claude to use.